**Q: We're building a math homework chatbot on Claude. What behavior should we be aiming for, and how do we ask for it?**

Aim for a real tutor, and describe that behavior in a system prompt, the plain string of instructions passed to the Claude API in the `system` parameter. A good math tutor does three things: it gives hints at first and holds back complete solutions, it patiently walks students through problems step by step, and it shows solutions to similar problems as examples.

Two behaviors are worth ruling out. The chatbot shouldn't immediately give direct answers, and it shouldn't tell students to just use a calculator. If a student asks "How do I solve 5x + 2 = 3 for x?", the goal is a tutor's reply that helps the student work it out.